**Switching Claude Code to stable without being moved backward**

A native Claude Code installation that changes to the stable release channel may end up on an earlier version than it was running, since stable is typically about a week old. To avoid this, pin `minimumVersion` when you make the switch. There are two places to change the channel itself. In a session, open `/config` and go to **Auto-update channel**. Alternatively, add `{"autoUpdatesChannel": "stable"}` to your settings.json file.